The onboarding tracker at a museum audio-guide scripting platform holds every new client at "waiting for identity check" until someone forwards a link. A client that the platform itself has flagged as eligible has been stuck there for days.

Nothing needs forwarding. For a customer that a platform marked as eligible for Enterprise Frontier Safeguards (EFS), Anthropic accepts the mark in place of its own verification. On Claude Platform, the platform doesn't create or send that customer a verification link for EFS.

The Claude Console might still display a Verification Portal link (https://portal.anthropic.com) when someone adds or marks a user profile. That link isn't needed for a marked customer either. The developer can change the tracker so that marked clients bypass the link step.